**basic vs full on Managed Agents memory calls. Difference?**

The `view` parameter decides whether a memory's `content` field is populated. A memory is a text document of up to 100KB inside a Claude Managed Agents memory store. The list endpoints accept `view` as either `"basic"` or `"full"`, so set it explicitly according to whether you need the text:

```
GET /v1/memory_stores/{memory_store_id}/memories?view=full
anthropic-beta: agent-memory-2026-07-22
```

Fetching a single memory needs no such setting to get the text. GetMemory (`GET /v1/memory_stores/{memory_store_id}/memories/{memory_id}`, `retrieve` in the Python and TypeScript SDKs) defaults to `"full"`. These endpoints are in beta, and the SDK adds the header above for `client.beta.memory_stores.*` calls.